**`marketplace_host_timeout` and the other temporary codes**

`marketplace_host_timeout` is one of eight report codes that mark a transient condition in marketplace validation, part of the Plugins API for Claude Enterprise. With any of them, an identical request might succeed later:

- `marketplace_host_rate_limited`
- `marketplace_host_server_error`
- `marketplace_host_timeout`
- `marketplace_host_unreachable`
- `marketplace_repo_access_denied`
- `marketplace_sync_transient_fetch_budget_exhausted`
- `marketplace_validate_network_error`
- `marketplace_validate_deadline_exceeded`

The last code is usually transient, but not always. It is reported when a validation does not complete within 120 seconds.